Transcription, recording, share and moderation are features that a Zoom Video SDK app for React Native can switch on selectively. The Zoom Plugin, built by a partner for Claude and hosted in anthropics/knowledge-work-plugins, ties this selective approach to apps where audience clients or host clients join custom sessions. Its Video SDK reference lists the case third among its scenarios and calls it the creator/live event companion.